**What does an agent actually end up with if the move off `coordinator` sends nothing but the new type?**

Suppose the update to a Claude Managed Agents (beta) agent carries only this:

```json
{ "multiagent": { "type": "multiagent_20261001" } }
```

That update replaces the entire `multiagent` block, so all four omitted settings take their defaults:

| Setting | Default |
| --- | --- |
| `advisor` | Disabled |
| `subagents.predefined_agents` | Empty list |
| `workflows` | Enabled |
| `subagents.inline_agents` | Enabled |

The agent loses the subagents you had listed and loses its advisor, the model it consults for guidance. It gains the ability to start workflow runs and to define subagents itself. To carry the listed agents and the advisor across, include both in this same update.